`diagnostics.previous_message_id` is an optional request field of the Claude Messages API, at most 256 characters long. It takes the `id` (`msg_...`) of the client's previous `/v1/messages` response. The server compares that earlier request's prompt fingerprint with the current one, and when the prompt-cache prefix could not be reused, the response includes `diagnostics.cache_miss_reason`. On the first turn there is no prior message to compare, so passing `null` opts in:

```json
{"diagnostics": {"previous_message_id": null}}
```